**Q: I read that Anthropic interviewed the company behind Devin. Now that AI does so much of the coding, what did their CEO say teams end up thinking about?**

In a Q&A with Anthropic, Scott Wu, CEO of Cognition, said that attention moves to the rest of the software process. Cognition makes Devin, one of the first AI software engineers. Asked where Cognition focuses as coding gets easier with AI, Wu answered: "One thing that happens now that the part of writing the code gets so much easier is you actually start thinking about all the other parts of the process and how to really optimize this." In his account, once producing code takes much less effort, people begin examining the other stages of building software and working out how to improve them.